"Organizations in the Northeast" names too broad an area when asking Claude to search for nonprofits or foundations. A narrower place gives better results, whether it is as tight as Brooklyn, New York, or a defined set of communities such as rural Montana. This advice on precise locations applies to the Candid connector, the beta integration through which Claude on paid plans searches Candid's nonprofit and philanthropic data.